**Rolling out a fixed MCP server set across a fleet**

An IT team that already runs Group Policy or Intune for Windows, Jamf or configuration profiles for macOS, or a fleet management tool for Linux can use it to push Claude Code's fixed MCP server set. No specific tool is mandatory. The requirement is a process with administrator privileges that can write to a system path, where it places the file `managed-mcp.json`.